**I'm brand new to Managed Agents on Amazon Bedrock and keep seeing `memory_store`. What is that, exactly?**

A `memory_store` is a named container for agent memories. In the beta Managed Agents API on Amazon Bedrock, the store is the thing that holds memories, and it has its own ID with the prefix `memstore_`.

Anthropic's sample store makes the idea concrete. Its `name` is "User Preferences" and its `description` is "Per-user preferences and project context." To put a store to use, you attach it to a session through `resources[]`. To look at a store's details, you call `GET /anthropic/v1/memory_stores/{memory_store_id}`, which returns a `BetaManagedAgentsBedrockMemoryStore` object.